Fishing boat captains use a mobile app that turns quota lease agreements into short summaries with Claude. One captain messages support after reading that his lease renews automatically: he wants to see what in the agreement backs that up before he relies on it. The developer has no way to show him.

The need here is accuracy and explainability of information, and the Claude Cookbook has a recipe with guidance on ensuring both. It is the Citations recipe, at https://platform.claude.com/cookbook/misc-using-citations

Citations matter in legal summaries because proper attribution supports credibility. Claude can be prompted to include accurate citations for all referenced legal points, which makes it easier for legal professionals to review and verify what was summarized. The developer can study the recipe, then revise the app's summarization prompt to ask for a citation with each point.